**Q: How do I configure the agent toolset and attach it to my agent in Rust?**

I'd like one setting for the whole toolset plus tweaks for individual tools. What's the structure?

**A:** Start from `BetaManagedAgentsAgentToolset20260401Params::new()`, the Managed Agents (beta) agent toolset type in the Anthropic Rust SDK. It has two levels: `.default_config(...)` holds toolset defaults, and `.add_config(...)` holds settings for one tool. `AgentCreateParams` receives the result through `.add_tool(toolset)`.

```rust
let toolset = BetaManagedAgentsAgentToolset20260401Params::new()
    .default_config(
        BetaManagedAgentsAgentToolsetDefaultConfigParams::new()
            .permission_policy(BetaManagedAgentsPermissionPolicy::auto()),
    )
    .add_config(BetaManagedAgentsWebFetchToolConfigParams::new().enabled(false));
let params = AgentCreateParams::builder()
    .name("Coding Assistant")
    .model("claude-opus-5-6")
    .build()
    .add_tool(toolset);
```

This example defaults to the `auto` permission policy and disables web fetch. Chain another `.add_config(...)` for each further tool. These types all come from `anthropic::types::beta::agents`.